A data engineer has Claude Code run a job that prints an enormous export. The result is saved to disk rather than shown in full, and later she wonders whether the saved file really holds everything or ends early.

Claude Code limits the size of such files and says so when the limit bites. Version 2.1.265, released September 8, 2026, added a 1 GB cap on tool results saved to disk. When a saved file was truncated, the preview shown in the conversation says that it was. Before relying on the saved file, she should read that in-conversation preview. If it reports truncation, the file on disk is incomplete, and the tail of her export is not in it.